**Release channel** is a setting in Claude Desktop v4.29.0 or later. Setting it to **Latest** gets you new versions sooner, and **Stable** is the channel you can switch back to. Find it under **Settings > This computer > System**. If the menu doesn't list **This computer**, go to **Settings > Desktop app** instead.